A mistaken domain or ID saved during setup of an MCP tunnel in Claude Enterprise is fixable. Suppose an operator runs the tunnel stack's setup component, `setup`, and later notices that the domain it stored is not the intended one. That value can be corrected afterward, and the same holds for an incorrect ID. The correction procedure appears under the topic named Wrong domain or ID.